**IDE auto-import offers too many choices for my Claude PDF upload class**

*Java, uploading a PDF from disk and then building a document block for a message. What are the fully qualified names?*

Four imports cover that job in the Claude Java SDK. Two come from the `files` models package, one from the `messages` models package, and one from the JDK:

```java
import com.anthropic.models.files.FileMetadata;
import com.anthropic.models.files.FileUploadParams;
import com.anthropic.models.messages.DocumentBlockParam;
import java.nio.file.Paths;
```

`FileUploadParams` describes the Files API upload, and `Paths` supplies the PDF's location through `Paths.get("/path/to/doc.pdf")`. `FileMetadata` is what `client.files().upload(...)` returns, and `DocumentBlockParam` is the document block that references the uploaded file by its ID. The Files API is out of beta; calling `client.files()` with no beta header needs SDK 2.56.0 or later.